`/clear` is a Claude Code command that clears the conversation history and resets the context Claude is working with. It is one of several helpful commands built into Claude Code, alongside `/init`, which scans the codebase and creates CLAUDE.md documentation, and `/memory`, which opens CLAUDE.md files for editing.

```
/clear
```